To learn prompt caching with the Claude API, a developer can take three consecutive Claude Academy lessons: one on prompt caching itself, one on its rules and one that shows it in action. Lessons on extended thinking, image support, PDF support and citations come before them, and a lesson on code execution and the Files API follows. A 5-minute quiz, the fifth of eight in the course, closes the group. All of these belong to the "Features of Claude" module of "Building with the Claude API".